Most teams at Anneke's manufacturing company swap Claude workflows freely, but the head of quality engineering wants nothing from that team passed around until it has been approved. So far the rule lives in a memo that people forget. Tightening the whole company would punish everyone else. A custom role in Claude Enterprise can help: it can switch off skill sharing and project sharing for one group's members. Skills are packaged workflows Claude loads when a task calls for them, and projects are workspaces with their own persistent context and files. With such a role applied to quality engineering, the product holds part of the approve-first rule while other groups keep a looser posture. It covers only part, so Anneke still relies on a named reviewer and a policy for the approval itself.